The advanced hooks reference in the hook-development skill of the plugin-dev plugin (`anthropics/claude-plugins-official`) ends by saying when its techniques apply. It states that advanced Claude Code hook patterns enable sophisticated automation while maintaining reliability and performance, and it advises: "Use these techniques when basic hooks are insufficient, but always prioritize simplicity and maintainability."